Timing matters when decommissioning a tunnel, because the cutoff is instant. On Claude Platform, MCP tunnels (research preview) route traffic to MCP servers hosted in a private network. A team planning a migration should not expect a wind-down window in which the retired tunnel keeps taking connections for a while. It stops accepting them at once and never resumes. The Claude Console action that behaves this way is **Archive**.